**Briefing: where `inspection-to-capa` sits in Claude for Manufacturing**

**Position.** The skill is Chain 2 of Anthropic's Claude for Manufacturing plugin. It joins `ncr-writeup`, whose skill file is loaded for steps 2 and 3, to `root-cause-capa`, whose file is loaded for steps 4 to 7. An NCR is a nonconformance report, and CAPA is corrective and preventive action.

**Metrics.** The chain claims two measures, CAPA closure time and first-pass yield, and `root-cause-capa` owns both. Inside the chain `ncr-writeup` also moves nonconformance closure time and escape response time. The chain leaves those two unclaimed, on the grounds that it is named for the corrective-action loop.

**End product.** A run ends on an 8D, the eight-discipline report, and its redacted customer pack. When the plant's own 8D template is not available, the skill has Claude use the standard eight-discipline structure, with a flag that the controlled template was unavailable.

**Shared files.** Five files from the plugin's shared folder are loaded at set points:

| File | Load when |
|---|---|
| `shared/contracts/ncr.md` | The handoff, and what blocks `root-cause-capa` |
| `shared/command-center.md` | The Quality page, and when "updated" may be said |
| `shared/live-dashboard.md` | The Quality Register: one row per NCR, the banner, the fallback |
| `shared/computed-figures.md` | Before stating any figure |
| `shared/approval-gates.md` | At both gates |

The two gates are pauses for human review. Gate 1 follows step 2, when the quality owner confirms the NCR and its containment, and Gate 2 follows step 7, when the redaction diff is reviewed.